# Checklist: did the change to your Claude Enterprise MCP tunnel succeed?

Use this list after deploying an edit to an MCP tunnel in Claude Enterprise. The evidence differs by platform, and the final item is shared.

## Docker Compose

These items follow the command that recreates the proxy (`mcp-proxy`) and the tunnel client (`tunnel-client`):

```bash
docker compose stop tunnel-client &&
  docker compose up -d --force-recreate mcp-proxy tunnel-client &&
  sleep 5 && docker compose logs mcp-proxy
```

- [ ] The output contains `mcp-proxy listening`. When that line is missing, take the host out of service with `docker compose stop tunnel-client`, fix the error, and rerun the whole command above.
- [ ] `docker compose logs tunnel-client` contains `relay authenticated`.
- [ ] The same log has no `at capacity` line. A failure on this item or the previous one means finding the cause among the tunnel client errors.

## Kubernetes (Helm, Argo CD, or `kubectl apply`)

For an install named `mcp-tunnel`, run the status command and then the pod listing:

```bash
kubectl -n mcp-tunnel rollout status deployment/mcp-tunnel
kubectl -n mcp-tunnel get pods -l app.kubernetes.io/component=gateway
```

- [ ] No old pod appears in the listing.
- [ ] Every new pod is Ready, meaning that it is connected to Anthropic. Pods that don't reach Ready signal a stalled rollout, which you correct immediately, as the leftover old pods serve only until their next restart.

## Every platform

- [ ] A tool call through the tunnel works. Run this test once the change is applied, unless the change is a stage of another procedure whose steps sent you to apply it.